**Why are there two `.await?` calls in the download line?**

*Reading some Rust that fetches Claude's output through the Files API. I expected a single `download(id, path)` call, but this one awaits twice. Redundant?*

Both are needed, because the Anthropic Rust SDK splits the job into two steps, and each step is asynchronous and can fail. First, `client.files().download(file_id).await?` fetches a file that Claude created, identified by its ID. Second, `.save_to(path).await?` writes that file to disk. Chained together, they look like this:

```rust
client.files().download(file_id).await?.save_to(path).await?;
```

Each `?` propagates the error from its own step. Keep in mind that the second step overwrites `path` if something is already there, so supply a path that you selected instead of the file's own name.